**We run a few different Claude models, Mythos 5 among them, and I'm worried one will disappear mid-project. Do I have to dig through each model's announcement to learn how long it stays around?**

No, one page gathers this. The Claude Platform "Model deprecations" page, at https://platform.claude.com/docs/en/about-claude/model-deprecations, gives the lifecycle status and the retirement commitments for every Claude model, so you can check all of yours in the same place.

Claude Mythos 5 shows what those two items look like. Its status is Active (verification required), it was released on June 9, 2026, and its retirement is not sooner than June 9, 2027. That date is the earliest possible retirement. If your project runs longer, note that Claude Mythos 5.2 is the current Mythos model.